**A 5s interval, two attributes and Active Time in Claude Code telemetry**

A default interval of 5s, up from 1s, took effect in Claude Code 1.0.8 on June 2, 2025. The attributes `terminal.type` and `language` appeared with version 1.0.28 on June 24, 2025. An Active Time metric was new in version 1.0.39 on July 3, 2025. All three changes belonged to the same Claude Code feature, its OpenTelemetry logging.